Claude can turn a biotech company's SEC filings, clinical trial protocol and patents into four deliverables: an integrated research memo, a downloadable financial model, an interactive scenario dashboard, and a patent cliff timeline that shows patent expirations against cash runway and projected revenue. Claude is a research tool, not a financial advisor. Its projections reflect the documents and assumptions the user provides and may not match actual outcomes, so consult a qualified financial professional before making investment decisions.